A backend engineer named Yuki is designing an overnight process that will transcribe a very large number of sales calls for quality scoring. Her first sketch has a worker that keeps asking whether each job has finished.

The partner-built Zoom plugin for Claude advises a different design at that scale. In its compliance/QA processing scenario, which uses Zoom Scribe's batch mode for transcripts generated offline, the `scribe` skill prefers webhook plus queue ingestion instead of synchronous polling for large volumes.

Batch jobs are submitted with `POST /aiservices/scribe/jobs`, and the skill says their state can be tracked by webhook or by polling. The preference for webhook and queue is tied to large volumes. Because Yuki's workload is large, she replaces the polling worker with a webhook that feeds a queue.